An astronomy club's star-chart agent was first set up with full internet access, though its commands only crunch local catalogs. Its maintainer plans to edit a single word in the network settings. On a Kubernetes install of self-hosted Claude Managed Agents, the switch to `closed` mode, which blocks internet access for sandbox pods, replaces the entire `egress` block of `cma-values.yaml`:

```yaml
egress:
  mode: closed
  closed:
    hosts:
      - name: cma-server.cma-server.svc
        address: 10.96.0.20   # your server's address
  cmaServer:
    pods:
      namespace: cma-server
      matchLabels:
        anthropic.com/role: server
    port: 8400
```

Set `address` to the IP address of your `cma-server` Service, since these sandboxes have no DNS. The `cmaServer` part stays because it opens the path to the servers: pods in namespace `cma-server` labeled `anthropic.com/role: server`, on port 8400. On an existing install, moving to `closed` permanently deletes every session's `/workspace` files, so copy what you need first.